The sanitizer in Anthropic's "A guide to the anatomy of effective commerce agents" (September 2, 2026) is the single step every backend read passes through, since the guide treats such reads as untrusted input. Third-party tool results such as listings, reviews, policies, seller messages, and stored memory are sanitized and wrapped in a fence with a fixed label. It strips control and bidirectional characters, removes anything imitating the fence markers, defuses text imitating a conversation turn or tool call, and caps the size, a design meant to stop a hostile listing from impersonating the system or filling the context. The prompt says fenced text is to report on, never to act on.